A developer looking for a sample app while building custom Zoom meeting layouts with the Layers API is directed to one by the Zoom plugin's Immersive Experiences guide, part of Anthropic's knowledge-work-plugins repository. The sample is not in Anthropic's repository. It is kept under the `zoom` account on GitHub, at https://github.com/zoom/zoomapps-customlayout-js, in the repository named zoomapps-customlayout-js.